**Does a tool function need to catch unparseable input itself?**

It does not, when it runs under the beta tool runner of Anthropic's Python SDK for the Claude API. Input that cannot be parsed never reaches the function body, so a handler placed inside the tool would not see this failure. With `stream=True`, the problem shows up in the calling code while a per-turn stream is being read. The exception type is `ValueError`, and the guard goes around the loop over the runner.

```python
try:
    for turn_stream in runner:
        for event in turn_stream:
            show(event)  # your own function
except ValueError:
    recover()  # your own function
```